Items (4), (5), and (6) close the six-item list in Claude Fable 5.1's client-side compaction prompt, which an application sends when it condenses a long conversation into a summary. They read:

```text
(4) exactly where things stand now — what has been covered, settled, or completed so far; (5) anything still open, unresolved, promised, or expected to happen next; (6) specific details that would be hard to reconstruct — names, numbers, dates, exact wording, links or references — kept exactly.
```

Together they record the present state, the pending work, and the precise details.